**Which rule let this call through?**

An administrator at a logistics firm is debugging why some agent tool calls ran freely while others stopped for approval. He has been guessing the cause from tool names in a spreadsheet.

Claude Managed Agents (beta) puts the answer on the tool use event. The `evaluation` field tells which resolved `permission_policy` produced the decision in `evaluated_permission`. Its `type` is one of three:

- `always_allow`, which accompanies `allow`
- `always_ask`, which accompanies `ask`
- `auto`, where the server judged that invocation individually

His parser has to treat the field as optional. On `agent.custom_tool_use`, `evaluation` is missing in two cases. One is when `evaluated_permission` is itself absent. The other is when the server refused the call before any policy applied, for instance because the tool was removed from the session. That second case shows `evaluated_permission` as `deny`.